While reading a skill a colleague shared, Yuki notices lines that start with an exclamation mark followed by a shell command. These commands run the moment the skill loads in Claude Code, and she wants her own script to look at each one first.

Such lines are injected commands: shell commands that run while a skill, or a command such as `/security-review`, is loading. In a skill's file they appear inline as `` !`<command>` `` or in a ` ```! ` block.

The hook event for them is `PreSkillShellCommand`, which runs before an injected command executes, so Yuki's script can log or block it. She registers the hook in a settings file or a plugin. The event requires Claude Code v2.1.332 or later, including in the desktop app and VS Code extension, because earlier versions run injected commands without calling it.